**I set `dangerouslyAllowBrowser` to `true` and my browser requests to Claude still come back 401. Why?**

The option only changes the SDK's side. The Anthropic TypeScript SDK ships with browser support turned off so that API credentials aren't exposed, and this client option turns it on:

```typescript
const client = new Anthropic({
  dangerouslyAllowBrowser: true
});
```

Some settings of your organization or workspace still block browser requests after that, and the result is a 401 error. Zero data retention (ZDR) is one such setting, so check whether it or a similar setting applies to you.

Keep in mind why the default exists: anyone who can open the page can copy the credential from its code. Claude API calls belong on your own back end, even for an internal tool.